A theme park is designing next season's ride, and its engineers query the design tracker through Claude. The project lead raises a worry about shared infrastructure: many companies connect to Anthropic the same way, so a bug might send the park's query to some other company's machines.

For an MCP tunnel in Claude Enterprise, the TLS session between Anthropic and your proxy covers this case. A routing fault can't send a request to another customer's proxy. In that session, Anthropic verifies the proxy's server certificate against the certificate authority (CA) certificates of your tunnel that aren't revoked or expired, and the private keys stay with you.

The protection has limits worth telling the lead. It applies only to the Anthropic-to-proxy hop, and it doesn't stop an attacker who impersonates the proxy with stolen credentials, such as a connect token plus a private key.